A screenplay-coverage service runs on Microsoft Foundry, and its product lead asks whether long script reports can be continued after a cutoff there, and whether the capability is a finished release.

Resumable Messages fits, and it is a beta everywhere it is offered: the Claude API, Microsoft Foundry, Claude Platform on AWS, Amazon Bedrock (not in AWS GovCloud, and on `bedrock-runtime` through InvokeModel only), and Claude Models on Google Cloud, both Anthropic managed and Google managed. The beta header is `resumption-2026-10-08`. Requests on a cloud platform such as Foundry must send it too, following the way beta features are sent on that platform.

As a beta feature, it is provided under the customer's agreement with Anthropic, such as the Commercial Terms of Service, and under the Beta Services section of the Service Specific Terms.